**Q: Prep checklist before switching our Claude Enterprise org from chat-only to the unified HIPAA configuration?**

The switch can't be undone, so finish these first:

1. Record which settings are on and each connector's tool permissions.
2. In GitHub, remove any required Claude Code Review check, or pull requests that need it can't merge.
3. Plan a replacement for MCP tunnels, and decide who turns inference hooks back on right away.
4. Have members save work from Cowork in the cloud, which they can't open afterward.
5. Have members back up local work, since idle sessions and transcripts can be permanently deleted.
6. Have IT update Claude Code and Claude Desktop and prepare members' computers, because older versions stop working.